A logistics company's security engineer pulls Claude activity records into a warehouse table every night. After a network timeout halfway through one run, the job retried, and the morning dashboard showed some events counted twice.

This is expected behavior of the Activity Feed in the Claude Compliance API (`GET /v1/compliance/activities`). Delivery is at-least-once. When a client paginates correctly, every activity comes back at least one time, so a complete traversal misses nothing. A retry after a partial failure, however, can hand back activities that the client has already saved.

The fix belongs in the client: deduplicate on each activity's `id` field before or during the write.

```text
for activity in page.data:
  if activity.id not in stored_ids:
    store(activity)
```

A unique constraint on the `id` column does the same job, and it keeps retried records from being stored twice.